**Applications of text embeddings**

Text embeddings, which represent strings as vectors of floating point numbers, support two basic operations: comparing how similar strings are, and clustering strings by their distance from one another. The embeddings guide in Anthropic's Claude Cookbooks says these operations allow for a wide variety of applications. It names three in particular: search, which it notes is popular in RAG architectures, recommendations, and anomaly detection.